Copying a conversation into a chat window and then pasting the answer into another app becomes unnecessary when Claude has direct access to both apps. With connectors turned on, Claude fetches what it needs from Messages or Notes and writes its organized results back there, with the Mac app Claude for Desktop providing these two connections as extensions. The mechanism that lets Claude link to everyday tools in this way is called the Model Context Protocol, abbreviated MCP.